**Moving self-hosted Managed Agents sandboxes to a newer release**

Bringing the Claude Managed Agents sandboxes on a Kubernetes cluster up to a newer release takes two actions. First, the Helm release, here `cma` in the namespace `cma`, is pointed at the newer version of the `cma-sandboxes` chart with the same settings file as before, updating any pinned digests or `image.tag` in it. Second, `preflight` runs again from a build of the newer release's tag. Later releases on an EKS cluster also keep their `--set runtimeClass.create=false` flag. The command for the first action is `helm upgrade`:

```sh
helm upgrade cma oci://us-docker.pkg.dev/anthropic-public-registry/sandboxes/charts/cma-sandboxes --version <newer version> --namespace cma -f cma-values.yaml --wait
```